Swati Ivanov, a QA engineer, asks Claude Code to run a slow end-to-end test suite in the background while she reviews other changes. After half an hour the run ends unexpectedly, and she wants to know why.

Claude Code 2.1.285 put a time limit on background Bash and PowerShell commands. The limit is the command's `timeout` when it runs with `run_in_background`; the default is 30 minutes and the maximum is 2 hours. When a command is stopped, Claude is notified.

Swati's suite hit the 30-minute default. A longer `timeout` lets it run further, up to 2 hours. A job that needs more than 2 hours will still be stopped at that ceiling.